**Q: I'm new to administering our Claude Enterprise account, and my understanding is that nobody on our side had to opt in to the $1,000 Claude Code and Cowork credits in June 2026. Is that correct?**

Yes, that's right. For the Claude Enterprise per-seat activation credits promotion, scheduled for June 2 to July 2, 2026, Anthropic enrolled organizations automatically, and no admin setup was required. The credits themselves still depended on each user meeting the conditions: being an eligible user on a usage-based Claude Enterprise plan and sending a first Claude Code or Claude Cowork message without having used either product on a Claude Enterprise plan before.